**Can any team lead set up Claude in our Slack channels, or does it take a specific role?**

Setup of Claude Tag belongs to a Primary Owner or Owner. Claude Tag is the way for teams to work with Claude inside Slack, and it is in beta on the Team and Enterprise plans.

The Primary Owner or Owner does two things. They grant Claude access to selected Slack channels, and they connect it to the tools, data, and codebases they choose. Once that is in place, members tag @Claude in one of those channels to delegate tasks. If you lead a team and want Claude in your channel, bring the request to someone who holds one of those two roles.